A contributor to the Anthropic SDK for Rust who learns that a representation they made in the contributor agreement is inaccurate has agreed to tell Anthropic, PBC. The commitment covers any facts or circumstances the contributor becomes aware of that would make the representations inaccurate "in any respect." It is set out in section 8 (Notification) of the Individual Contributor License Agreement v2.2, published as CLA.md in the GitHub repository anthropics/anthropic-sdk-rust.